Four forward quarters of consensus mean earnings-per-share estimates, added together, form the denominator of the forward valuation multiple in an earnings preview made with the earnings-preview-beta skill from the S&P Global plugin. They are pulled from S&P Capital IQ by asking for quarterly periods and setting `num_periods_forward` to 4:

```
get_consensus_estimates_from_identifiers(identifier='[TICKER]', period_type='quarterly', num_periods_forward=4)
```

The report template calls the sum NTM EPS (next twelve months). Dividing the stock price by it produces the figure listed in the appendix as NTM P/E.